The Claude use-case library can be filtered to Claude Cowork. With that filter applied, it serves as a place to find ideas and inspiration on what to delegate next. The Claude Academy course "Introduction to Claude Cowork" includes the library among its recommendations for going deeper, in the same list as "Claude 101" and two learning paths on working with AI.